Node.js, Python, .NET and static projects are the four types named for hosting in one Claude marketplace listing. Someone who has built an app on any of these with Claude Code, Cursor or another AI agent and wants it online fits the case that listing describes. The plugin behind it is called CMO Studio, and the supported types are as its listing states them.